Looking for a way to hand a custom HTTP client to a Claude client in Ruby leads nowhere: the Anthropic Ruby SDK doesn't let you replace it at client creation. That sets Ruby apart from Java, which has `ClientOptions.builder().httpClient()`, and from C#, which has `HttpClient`. What the Ruby constructor, `Anthropic::Client.new`, does take is an option named `proxy`.